**Recipe: copy everything downloadable from a Claude Managed Agents session to disk (Java)**

*You need:* an Anthropic Java SDK client, a Managed Agents session that has gone idle, and write access to a local directory.

*Steps*

1. Make a folder per session with `Files.createDirectories`.
2. Request the session's files, scoped by session ID and carrying the beta `managed-agents-2026-04-01`.
3. Walk the results with `autoPager()`.
4. Pass over any entry that is not downloadable, since the list also holds the files you mounted.
5. Fetch each remaining entry and store it under its file ID.

```java
var outDir = Files.createDirectories(Path.of("session_files", session.id()));
var page = client.beta().files().list(FileListParams.builder()
    .scopeId(session.id())
    .addBeta("managed-agents-2026-04-01")
    .build());
for (var entry : page.autoPager()) {
    if (!entry.downloadable().orElse(false)) continue;
    try (var download = client.files().download(entry.id())) {
        Files.copy(download.body(), outDir.resolve(entry.id()), StandardCopyOption.REPLACE_EXISTING);
    }
}
```

*Notes*

Step 2 and step 5 start from different namespaces: listing is `client.beta().files().list(...)`, while fetching is `client.files().download(...)`. Uploads share the namespace of the listing call, and a third namespace, `client.beta().sessions().resources()`, is where a session's resources are added, listed and deleted.

In step 5 the download lives in a try-with-resources block, and `download.body()` feeds `Files.copy`. With `StandardCopyOption.REPLACE_EXISTING`, a local file of the same ID is overwritten.

*Timing.* Running the recipe at the very moment the session turns idle can give a short result, because output files may need a few seconds before they are listed. If something you expect is missing, wait briefly and run it again.